An unexplained line of Claude Haiku 5.5 usage shows up on a statement at a boat-rental marketplace. The developer who spots it is puzzled, since none of the booking agents that she wrote for self-hosted Claude Managed Agents were built around that model. A colleague recently switched on automated reviews of agent sessions.

That explains the line. The colleague enabled risk detection, and every review that it performs calls Claude Haiku 5.5. Those calls travel through the inference provider of the self-hosted server, meaning the service that carries the server's model calls, and that provider bills the company for them.

To relate the charge to review activity, an administrator can open the **Risk detection** page, which shows the cost of the last completed check. Claude Haiku 5.5's rates on the Claude API are listed under Model pricing.